**Q: I thought Anthropic's official plugin marketplace always sets itself up in Claude Code. Why is it missing on machines where we only run `claude -p`?**

The official marketplace registers itself only in an interactive terminal session, and even there only when the `strictKnownMarketplaces` allowlist permits it. A `-p` run never registers it, and neither does a terminal attached to a cloud session. As an administrator, don't rely on self-registration. Add an explicit `extraKnownMarketplaces` entry to Claude Code managed settings:

```json
{
  "extraKnownMarketplaces": {
    "claude-plugins-official": {
      "source": { "source": "github", "repo": "anthropics/claude-plugins-official" }
    }
  }
}
```

If your policy sets an allowlist, include the same source there, or Claude Code refuses to register the entry.